Traffic around the egress gateway of self-hosted Claude Managed Agents involves two endpoints that are easy to confuse. Sandboxes need a `host:port` for the gateway's proxy port, which you must provide yourself in `egress.gateway_proxy_address` (`CMA_EGRESS__GATEWAY_PROXY_ADDRESS`). The server, for its part, runs an additional listener reserved for the gateway, on all interfaces at `:8410` unless you change `egress.gateway_listen` (`CMA_EGRESS__GATEWAY_LISTEN`). Configuring either address while the gateway is disabled stops the server from starting.